Every week, a business development rep named Jonas pastes the same long instructions into Claude from a saved text file: which deals to pull from the CRM, how to compare them, and how to lay out the brief. When he skips a paragraph, the result comes out different.

A Skill fits this need. A Skill packages a workflow so that Claude can repeat it. Jonas instructs Claude to create a skill based on his preferred process, including how he wants data pulled, analyzed and formatted. From then on, each time he requests a sales prep artifact (the brief he scans before a call), Claude automatically conducts the research and analysis using new data. The workflow still draws on his connected CRM, such as HubSpot or Salesforce, to find comparable opportunities.